An application that needs thinking from Claude Haiku 4.5 cannot get it through adaptive thinking, and neither can one built on Claude Opus 4.5, a deprecated model. Both offer extended thinking alone in the Claude API, so the request states a fixed thinking budget. That budget stays in the code until a model with adaptive thinking takes over. It is written as `thinking.type` `"enabled"` with a number in `budget_tokens`.